**Running with `--disable-slash-commands`. New agent files aren't loading. Bug?**

It's how that flag behaves. A Claude Code session started with `--disable-slash-commands` doesn't watch `~/.claude/agents/` or `.claude/agents/`, the two directories where subagents are defined as markdown files. Such a session always needs a restart to load new agent files, so waiting won't help.

Without the flag, Claude Code ordinarily watches both directories and picks up a new or edited agent file within a few seconds, no restart required. If you keep the flag while writing subagent definitions, restart the session after adding each file.